Claude Security, Anthropic's product for scanning code and generating targeted patches, went through a preview with hundreds of teams. Anthropic says it learned from those teams in three areas: detection quality, getting from finding to fix faster, and turning scans into ongoing coverage. These lessons are listed as a topic, under the heading "What we learned in preview", for the webinar "Claude Security: Putting Claude to Work for Defenders".